**I've got a stack of case documents and need a timeline of events. I also expect more documents later. Is there something in Claude for this?**

The `/chronology` skill in the Litigation Legal plugin handles both needs, since it can build a new chronology or update an existing one. It works from the document sources you declare and from your uploads. The skill extracts dated events, removes duplicates, and tags each event by significance according to the matter theory. Litigation Legal is one of twelve practice-area plugins for legal teams, and it may not be available to you yet if your admin manages plugins.